A beekeeping cooperative gave its hive-inspection project a Claude Console workspace of its own. A developer copies deployment settings from an older project in the organization's default workspace to connect Claude agents to the inspection MCP server, and wonders what the copied file lacks.

For an MCP tunnel (research preview on Claude Platform) that uses programmatic access, a workspace other than the organization's default adds two steps.

First, add the federation rule's service account to the new workspace. The Tunnels API authorizes against the service account's workspace memberships, so membership there is what counts.

Second, pass the workspace ID at deploy time. The setting's name depends on how the tunnel stack is deployed: `api.wif.workspaceId` with Helm, or `ANTHROPIC_WORKSPACE_ID` with Docker Compose.